**Making embeddings more informative in a RAG system**

Developers who want a retrieval augmented generation (RAG) pipeline to match user queries to the most relevant documents can try giving each chunk's embedding more context. A short summary written by Claude distills what the chunk is about, and embedding it with the original content is meant to help at embedding time and at retrieval time. The Claude Cookbook RAG guide (July 2, 2024) names this approach summary indexing and says only that it can potentially improve retrieval.